**Q: Before I send an analysis out, which data quality checks does the validate-data skill in Anthropic's Data Analyst plugin call for?**

A: Its pre-delivery QA checklist, meant to be run before any analysis is shared with stakeholders, has six data quality checks. Source verification confirms which tables or data sources were used and whether they are the right ones for the question. Freshness checks that the data is current enough and that the "as of" date is noted. Completeness means no unexpected gaps in time series and no missing segments. The remaining three are null handling, deduplication and filter verification. Data quality is one of four groups in the checklist, alongside calculation, reasonableness and presentation checks.